While reviewing a registration form produced with an AI coding tool, a junior engineer decides that the checks on user input are too loose. He wants email addresses and password lengths handled properly, and he has typed "fix the validation" but not yet sent it.

Anthropic's article "How to scale agentic coding across your engineering organization" recommends giving specific feedback on output when working with agentic coding tools such as Claude Code. It contrasts his short phrase with a fuller one:

```
The error handling is too generic—add specific validation for email format and password length
```

This message says what is wrong with the current result (the error handling is too generic) and what to add (validation for email format and for password length). Anthropic states that such feedback guides improvement better than "fix the validation."